# Moving from Docker Compose to Kubernetes: what changes for files on self-hosted Claude Managed Agents

A team that has used the Files API (in preview on self-hosted Claude Managed Agents servers) on Docker Compose meets several differences when it builds a Kubernetes deployment.

**Copying is a separate switch.** Copying means that the server moves files into and out of agent sandboxes. Under Docker Compose it starts as soon as the Files API is on. Kubernetes needs copying turned on in addition to the Files API. Workers that you start yourself need another way to move data in and out.

**The settings sit in the server values file.** Both the file store, which holds file contents, and 1 GiB of additional memory are declared in the `server` block. This Azure Blob Storage version starts from the chart's default memory, and its numbers already include the extra 1 GiB:

```yaml
server:
  resources:
    requests: {memory: 2560Mi}
    limits: {memory: 7Gi}
  config:
    files:
      store:
        backend: azure
        azure: {account: acmecmafiles, container: files}
```

**The fields depend on the cloud.** The value of `backend` is repeated as a key, and that key holds the backend's own fields. Azure needs `account` and `container`. Amazon S3 is written `{backend: s3, s3: {bucket: <bucket>, region: <region>}}`, and Google Cloud Storage is written `{backend: gcs, gcs: {bucket: <bucket>}}` with no region field.

**A rehearsal needs care.** It is tempting to test the new cluster against a copy of the production database. A server running on such a copy, staging included, can delete your files if it can reach the store. Only one deployment should have access to a given file store, so keep the rehearsal server away from the production one.